`Can not found tool: ... in this MCP Server` (`-32602`) is a Zoom MCP connection error. It means that the requested tool does not exist on the active MCP server, or that the request went to the wrong MCP surface, since Zoom has separate servers. The troubleshooting guide in the partner-built Zoom plugin for Claude says to re-run `tools/list`, use the current tool names which that server exposes, send Zoom Docs-specific requests to the dedicated Docs MCP server, and route Whiteboard-specific requests to the plugin's whiteboard skill.